Aisha writes the client for a sales team's agent. Used to batch APIs, she starts coding a handler for replies in which some items succeeded and others failed, then cannot find such a reply from the MCP server.

There is none to handle. In the MCP Events extension defined by SEP-3415 (Final, created 2026-10-05), `events/poll` has no partial-success model, because each request carries a single subscription, meaning one event type name with its arguments.

A poll that fails comes back as a standard JSON-RPC error response. The errors are `NotFound`, `Forbidden`, `InvalidParams` and `Unsupported`; polling an event type that the server has removed, for instance, returns `NotFound`. Her code needs two branches per poll loop: a result with `resultType: "complete"`, or a JSON-RPC error that concerns only the subscription in that request.